# Design Note: Monitoring and Audit Pipeline for Claude Desktop on 3P

**Context.** Claude Desktop on 3P sends inference through a third-party provider instead of Claude Enterprise, and monitoring becomes the organization's job. What gets captured should be decided before rollout.

**Primary feed.** The app exports OpenTelemetry data to a collector the organization runs. This export covers many capabilities of the Compliance API and the Analytics API. By default only metadata is sent, and that metadata includes the user's identity and the paths of connected folders. When skill scanning is turned on, a scan summary can quote the skill. Prompt and tool content is opt-in and goes nowhere except the organization's collector.

**Shell commands.** Adding `toolDetails` to `otlpContentCapture` puts the shell commands Claude runs into the export. Long commands arrive shortened, so the record may not hold the full text.

**Why gateway logs are not enough.** An LLM gateway observes model requests and responses. Session events recorded on the device, permission decisions among them, are invisible to it.

**Receiver requirements.** The endpoint must accept OTLP, the OpenTelemetry protocol, over HTTP in both protobuf and JSON encodings. A monitoring platform that takes only its own format needs an OpenTelemetry Collector in front of it to forward the data.

**Administrator activity.** Organizations that use the Enterprise Admin Console can also turn on the Compliance API to record what administrators do. Enabling it starts recording in every organization under the same parent organization, so check what it captures before turning it on.